**In our Claude usage report grouped by `user_profile_id`, is the `null` row purely requests where we forgot the ID?**

Not purely. In the Usage and Cost Analytics API (beta), which offers this measurement on the Claude API and Claude Models on Google Cloud (Anthropic managed), the `null` row covers usage that named no user profile, meaning no end customer's `uprof_` ID. That includes usage that isn't a request, such as code execution container time. To separate it out, also group by `product` and ignore rows whose `product` is `null`.

If `null` is the only row, the report might be leaving out your user profiles. Verify attribution another way: count IDs in your own logs, test each code path with a malformed ID, or ask your account team.